**An approval handler that suddenly gets busy**

For weeks, the approval function in Devon's build-automation agent saw little traffic. Then he added a step that moves the session to a different model, and the function started receiving tool calls that a reviewing model used to decide.

Devon's Claude Agent SDK session had been in auto mode (`auto`), where a classifier model allows or blocks actions such as shell commands and network requests. The new model isn't supported in auto mode, so the switch through `set_model()`, `setModel()`, or `applyFlagSettings()` changed the session to `default` mode, a behavior that requires Claude Code v2.1.299 or later.

From that point on, calls that need approval and match no allow rule reach the application's `canUseTool` callback. Devon should make that callback ready to decide these calls, and he can add allow rules, which approve matching calls automatically, for the operations he trusts.